Artificial intelligence and large language models form what Anthropic describes as a unique context for questions of data privacy and security. That context frames two things the company looks at together: what its customers need, and what privacy laws and regulations around the world say. Anthropic names this AI-specific framing as part of its holistic approach when it explains its position on GDPR (the General Data Protection Regulation) and related issues.